A session ID like `session_01JZCh78XvmxJjiXVy3oSi7K` is what later `ant` CLI commands need in order to send messages to a Claude Managed Agents agent or read its replies. You obtain one by starting a session, which presupposes an existing agent and an existing environment. The output looks like this, with other fields omitted:

```json
{
  "id": "session_01JZCh78XvmxJjiXVy3oSi7K",
  "status": "running"
}
```

That result is produced by `ant beta:sessions create`, called with the two IDs and a title:

```bash
ant beta:sessions create --agent <agent_id> --environment-id <env_id> --title "Summarization task"
```